A computer science student, Kofi, asks Claude Code to build his project, run the tests, and commit the result. He assumes all of this happens in one long-lived terminal like his own, so anything one step sets up should be there for the next. Some of it isn't, and he can't see why.

Claude runs builds, tests, and `git` commands through Claude Code's Bash tool. Separate commands don't share a shell process, so only part of the state can survive from one command to the next. Two things can persist: Claude's working directory, and the setup from Kofi's shell startup file.

An environment variable set with `export` in one command is a typical casualty, because the next command doesn't have it. Kofi should expect each command to begin with only those two kinds of carried-over state.